**What `claude_code.safety_event` recorded**

`claude_code.safety_event`, an OpenTelemetry event from Claude Code v2.1.307 through v2.1.311, recorded cases such as these:

- A check refused a tool call or required a permission prompt, with some calls excepted.
- The sandbox's network proxy refused a connection or request.
- A hook blocked a result or the end of a turn.

The event exported together with Claude Code's other events and had no separate setting. Claude Code v2.1.312 and later don't send it.